**Managing a WebSocket connection to Zoom: an overview**

Anthropic's knowledge-work-plugins repository on GitHub contains a Zoom plugin under `partner-built/zoom-plugin`, a Claude plugin for planning, building and debugging Zoom integrations. Its websockets skill includes a reference file, `connection.md`, titled "WebSockets - Connection Management". The file is a detailed guide to managing WebSocket connections to Zoom, and its examples are written in JavaScript.

The guide divides the life of a connection into five steps. A client first generates an access token through Server-to-Server (S2S) OAuth. It then opens the WebSocket with that token, receives events in real time, handles disconnects by reconnecting, and closes the connection when it is done.

The token comes first because, according to the guide, a Zoom WebSocket connection requires a valid S2S OAuth access token. In the second step that token travels in the URL, next to the subscription ID:

```
wss://ws.zoom.us/ws?subscriptionId={SUBSCRIPTION_ID}&access_token={ACCESS_TOKEN}
```

Here `subscriptionId` is the WebSocket subscription ID from Marketplace, and `access_token` is the S2S OAuth token.

For the third step, the guide's `ReconnectingWebSocket` example class runs each incoming message through `JSON.parse` and hands the result to a method named `handleMessage(event)`:

```javascript
this.ws.on('message', (data) => {
  this.handleMessage(JSON.parse(data));
});
```

```javascript
handleMessage(event) {
  // Override this method to handle events
  console.log('Event:', event.event, event.payload);
}
```

The default version logs two fields, `event.event` and `event.payload`. Applications are meant to override the method with their own handling.